**Q: Our production export and our ERP pull end on different days, and lots of rows won't join. What does the Claude for Manufacturing plugin call that?**

The plugin's data-consolidate skill classifies it as Class 7, "Date-window mismatch", one of its eight classes of join failure. It arises when two sources being joined cover different date ranges. The skill's `mismatch-classes.md` reference illustrates it with a production export that covers 1–31 August and an ERP pull that covers 1 August to 3 September. Records dated in the days that only one of the two covers have no possible partner on the other side. The reference describes this as "A coverage problem, not a data problem."